Deleting an agent memory document produces a memory version of its own, the deletion tombstone. The Claude Compliance API can report the tombstone's tagged ID, for example "memver_01HX...", in the optional `memory_version_id` field, which connects the deletion to the version history. The same record names the memory in `memory_id`, its store in `memory_store_id` and, optionally, a workspace in `workspace_id`. In the feed at `GET /v1/compliance/activities`, it is a `PlatformMemoryDeleted` object of type `platform_memory_deleted`.